**Privacy questions about the crisis resources in Claude**

Claude may show crisis helplines and a digital safety plan (a short personal plan for moments when thoughts of suicide or self-harm arise). Two separate privacy matters come up: what happens to Claude conversations, and what happens to conversations with a helpline.

**Will a helpline responder have read my chat with Claude?**
No. Anthropic does not forward Claude conversations to helplines. What you write to Claude stays with Anthropic, and helpline staff have no view of your messages, your account details, or any other part of your Claude usage.

**Does the safety plan receive anything from Claude?**
It receives nothing. The tool comes from Koko, a nonprofit that builds free, anonymous mental health tools and is separate from Anthropic. It has no access to your conversations or account, and you can make a plan without creating an account.

**Can a helpline tell my family that I got in touch?**
As a general rule it won't contact your family or anyone else, because what you say to support personnel is treated as confidential.

**When might confidentiality not hold?**
The chief exception is a case where the responder believes an immediate, serious safety risk exists. Responders in that position will usually try to work with you before taking other steps. Each helpline's policy differs a little, and you are welcome to ask about it when you connect.

**How much do I have to disclose?**
Only what you choose. You can stay anonymous, with no need to give a name, and helplines won't push you past what you are ready to share.